One pattern can cover many groups when a self-hosted Claude Managed Agents server assigns single sign-on roles. `ops-?` matches `ops-a` but not `ops-ab`, because `?` stands for one character, whereas `ops-*` matches both, because `*` stands for any run of characters. A group name can also match exactly. Each one is paired with `admin`, `developer` or `user` in the `roles` field of an `auth.issuers` entry, and a caller with several matches receives the highest role. The caller's groups come from the `groups` claim unless `groups_claim` names another claim or, with a leading `/`, a JSON Pointer into nested claims.